**Q: If I put the Claude Code locks in a lower-priority admin source and another managed source wins, are they all ignored?**

Some keep working. From an admin source ranked below the winning one, the sandbox locks `allowManagedDomainsOnly` and `allowManagedReadPathsOnly` still apply. `allowManagedPermissionRulesOnly` also continues to block allow rules and `additionalDirectories` supplied through parent settings, the settings a host app passes when it launches Claude Code. Two effects need the winning source by default: the hooks lock `allowManagedHooksOnly`, and what `allowManagedPermissionRulesOnly` does to the developer's own rules. To get those, set the keys in the winning source, or use the `managedSourcesBehavior` merge opt-in, under which Claude Code applies the strictest value that any source sets for each lock.